A code migration product needs its lead agent to do three things: convert many files in the background, pass specific tasks to a specialist, and consult a model for guidance. The developer had planned three separate agents with glue code between them.

One `multiagent` block in Claude Managed Agents (beta) holds all three. `workflows` covers dynamic workflows, which are background programs running many agents. `subagents` covers direct delegation, and `advisor` names the model to consult. In JSON, with placeholder agent IDs:

```json
{
  "multiagent": {
    "type": "multiagent_20261001",
    "workflows": {
      "type": "enabled",
      "predefined_agents": [{ "type": "agent", "id": "agent_..." }]
    },
    "subagents": {
      "type": "enabled",
      "predefined_agents": [{ "type": "agent", "id": "agent_..." }]
    },
    "advisor": { "type": "enabled", "model": "claude-opus-5-6" }
  }
}
```

The two lists are separate, and each can hold up to 20 agents. This type and advisor models aren't available on Amazon Bedrock.